**Q: I assumed sending Claude for M365 telemetry to our own OpenTelemetry collector was only for Claude Enterprise customers. We connect the Word and Excel add-ins through Amazon Bedrock. Are we out of luck?**

You're covered. A custom OpenTelemetry collector, which is a collector you operate that receives the add-ins' audit telemetry, is available to two groups. The first is Claude Enterprise organizations. The second is direct-provider deployments, where the add-ins run on Amazon Bedrock, Google Cloud Vertex AI, Microsoft Foundry, or an LLM gateway. Your Bedrock deployment belongs to the second group. The capability covers audit telemetry from Claude for Excel, PowerPoint, Word, and Outlook.